Helen teaches secondary-school chemistry and keeps a private list of odd moments with Claude. One entry records a reply she thought was unsafe. Another records a time when a safety measure seemed to get in the way of an ordinary lesson-planning request. She assumes only the first is worth telling anyone about.

Anthropic welcomes both. It accepts reports of safety issues by email so that it can improve the safety and harmlessness of its models, and it also wants to hear when its safety mechanisms cause user experience issues. Helen should email each case to Anthropic instead of leaving it in her notes. The one requirement is detail: a report should contain enough for Anthropic to replicate the issue, so a bare remark that Claude behaved strangely would fall short.